**Q: `--system-prompt` and `--append-system-prompt` do the same thing in Claude Code Action, don't they? I was going to use the shorter one for my extra instructions.**

They differ, and the shorter one is not the match for extra instructions. In the `claude_args` input of Claude Code Action (`anthropics/claude-code-action`), `--append-system-prompt` adds your text to the default system prompt. That matches how the v0 input `custom_instructions`, deprecated in v1.0, behaved. `--system-prompt` replaces the default system prompt entirely. To keep the default and add guidance on top of it, use the append flag:

```yaml
claude_args: |
  --append-system-prompt "Focus on security"
```